**Q: `modernize-verify` failed because of my environment, not the code. Now what?**

Run the test suite somewhere the tool actually works, then verify again. When a module in the Code Modernization plugin for Claude Code comes out PARTLY PROVEN or NOT PROVEN and a reason is a failure caused by the current machine, the prescribed next step is to run the suite in a terminal outside the sandbox, or in CI. After that, you run `/code-modernization:modernize-verify` once more. Claude cannot change the verdict to excuse the machine: a script computes it and counts tests only from files that it parses itself, so the result file or raw log of the test run has to be kept.